**Sending up to 25 Salesforce subrequests in one call**

Twenty-five subrequests fit in one Salesforce call, and the choice of endpoint depends on whether they need each other's results. If they do, each entry in `compositeRequest` carries `method`, `url`, `referenceId` and optionally `body` and `httpHeaders`, prior results are cited as `@{RefId.fieldPath}`, and `allOrNone` and `collateSubrequests` are optional; this is `POST /composite`. If they are independent, entries in `batchRequests` carry `method`, `url` and an optional `richInput`, with an optional `haltOnError`; this is `POST /composite/batch`, which has no cross-references and no transaction. Anthropic's claude-tag-plugins repository documents both in its Salesforce plugin.